Between a failed attempt and the next one, Claude API SDKs back off exponentially, waiting from 0.5 up to 8 seconds, unless the response states a wait time. An application that sends HTTP requests directly, with no SDK, has to build this handling itself: backoff, a cap on the number of retries, and respect for two response headers. Whether to try again comes from `x-should-retry`, and the length of the wait comes from `retry-after`.